**`period_to_date_spend` in `SpendSummary`**

`period_to_date_spend` reports how much a member has spent so far in the current period, as part of the Claude API's `SpendSummary` object (the per-member effective-limit report row). The value is a non-negative decimal string in the minor unit of `currency`, meaning cents for USD. Metered usage is not rounded to whole cents, so up to three decimal places can appear, as in `"12050.5"`. When the spend reading is temporarily unavailable, the field reads `"0"`.